A physics graduate student named Tobiah keeps his data-upload scripts in a plain folder on his laptop, with no version control. He has Claude Code rewriting them, and he installed the security-guidance plugin, which makes Claude review its own code changes for vulnerabilities. The deeper review that he expected after each of Claude's turns never shows up.

The folder itself is the cause. The plugin's end-of-turn review and its commit review both diff against git state, so both skip silently when the working directory is not a git repository. The per-edit pattern check, which matches patterns as Claude edits files, works anywhere, so Tobiah still has that layer.

To get the other two reviews, he needs to make the folder a git repository or work in a directory that already is one. If they are still missing afterward, `~/.claude/security/log.txt` holds the plugin's runtime diagnostics.